Tallying spans can undercount the calls made in a session. In Claude Managed Agents (beta header `managed-agents-2026-04-01`), a session with async tools emits OpenTelemetry spans, and a developer might total them to report call volume. Some calls can be absent from that total, and the trace can't fill in for a missing event either. The calls that drop out are those that have no event: lacking an event, such a call lacks an OpenTelemetry span as well.